Before approving a request, Gunnar wants to know what his signature means. He is the named risk owner at a manufacturing firm, and the documentation team has asked for Claude to edit their wiki pages for them.

The request is a write grant on a Claude Enterprise connector, the link that gives Claude access to another application. After the group receives write access, Claude can change the wiki on members' behalf. Acting as the member, it can change or overwrite information there. Claude inherits each member's own permissions from the connected service, so a page a member cannot access stays out of reach. In Cowork, a member still confirms each write unless Allow "Always allow" for connector tools is on.

By accepting the grant, Gunnar takes on its risk, which sits with the owner who accepted it.